**Q: Screen share in the Zoom Video SDK for web always renders to a canvas, doesn't it? Mine shows nothing.**

No, a canvas is only one of two possibilities. According to the troubleshooting guide in the Zoom plugin for Claude, `startShareScreen()` fails or shows nothing when it receives the wrong element type. Call `stream.isStartShareScreenWithVideoElement()` first. If it returns true, pass a video element, and otherwise pass a canvas element:

```typescript
if (stream.isStartShareScreenWithVideoElement()) {
  const video = document.getElementById('share-video');
  await stream.startShareScreen(video as unknown as HTMLCanvasElement);
} else {
  const canvas = document.getElementById('share-canvas');
  await stream.startShareScreen(canvas);
}
```

The `video as unknown as HTMLCanvasElement` expression is the TypeScript cast the guide applies when handing over the video element.